**Controlling how a process diagram looks**

When a process diagram needs a particular form and finish, the request to Claude can spell those out alongside the description of the task. A user can ask for paths that curve organically, typography that is bold and professional, a natural color palette, smooth Bezier curves, interactive zoom and pan, and information design at a Tufte level. Claude Academy's example prompt asks for all of these and names the diagram type as a Sankey flow diagram, in which band width represents volume.